**Test setup** is the bucket check to look at when the **Enterprise Frontier Safeguards** card can't be selected for a workspace in the Claude Console. This applies to the EFS beta on Claude Models on Google Cloud (Anthropic managed). If the bucket passed and the card is still unavailable, contact your Anthropic account team. An organization with a Legacy Zero Data Retention (ZDR) arrangement should not create the workspace at all when the card isn't selectable during creation.